A Claude Duet transcript from the Compliance API (remote session endpoints, beta, Claude Enterprise only) is a partial record. The content it leaves out includes:

* Claude's side of voice calls
* Memory, internal tools, and many other tools' inputs and results
* Helpline and election information banners
* Claude's earlier turns in a session that was moved from another product

These are examples of omitted content, so other gaps are possible.